A law lecturer preparing a seminar on court reform wants to know whether a chat helpline built for Indian litigants could work in other countries, and how large its backers think the reach could be. Utkarsh Saxena, co-founder and CEO of the legal-tech nonprofit Adalat AI, addressed this for Adalat AI's Claude-powered WhatsApp chatbot, which summarizes and translates court orders for litigants. His claim carries a condition: "If the chatbot proves itself in India, the model is replicable across the Global South." He added that "The Anthropic partnership could scale with us into common-law jurisdictions serving over two billion people." The lecturer can present both statements as Saxena's forward-looking view, with the replication depending on results in India and the two-billion figure describing a possibility.